**Removing a single spend cap**

*I created a cap on our Claude apps gateway by mistake. How do I look at it and get rid of it?*

Use the cap's ID, which starts with `spl_`. `GET /v1/organizations/spend_limits/{id}` fetches that one cap, and `DELETE` on the same path removes it. With the ID in `$CAP_ID`:

```bash
curl -sS -X DELETE \
  "https://claude-gateway.internal.example.com/v1/organizations/spend_limits/$CAP_ID" \
  -H "x-api-key: $GATEWAY_ADMIN_WRITE_KEY"
```

The delete returns `{type: "spend_limit_deleted", id}`. A key from `admin.read_keys` can fetch the cap but has `GET`-only access. Deleting takes full access: a key from `admin.write_keys`, or a gateway bearer token whose `groups` claim includes one of `admin.admin_groups`.